Claude Haiku 5.5 is fastest when its effort level is set to `low`. That setting suits chat and short tool tasks, which makes it a fit for a customer support agent built on the Claude API. Claude Haiku 5.5 is the model to try for support chat when retrieval-augmented generation (RAG), tool use or long prompts keep replies too slow even after effort has been lowered.